**Deprecated: `user_ids[]` with `updated_at.*`**

The pairing of `user_ids[]` with any `updated_at.*` filter (`gt`, `gte`, `lt` or `lte`) on the Claude API compliance endpoint `GET /v1/compliance/apps/chats` is deprecated. After 2026-09-22, requests that use the pairing are rejected with HTTP 400. Here `user_ids[]` limits results to chats created by specific users, and `updated_at.*` limits them by update time. Polling by update time should omit `user_ids[]` and use `order_by=updated_at` with `after_id` pagination.